In Claude for Foundation Models (beta, Swift), Claude is made to conform to `LanguageModel`, a protocol defined by Apple's Foundation Models framework. That conformance lets a `LanguageModelSession`, the session API used with Apple's on-device model, drive Claude as well. Four capabilities carry over and work the same way: `respond(to:)`, streaming, guided generation, and tool calling.

```swift
let model = ClaudeLanguageModel(
  name: .sonnet5,
  auth: .apiKey(ProcessInfo.processInfo.environment["ANTHROPIC_API_KEY"] ?? "")
)
let session = LanguageModelSession(model: model)
let response = try await session.respond(to: "Suggest a name for a hiking app.")
```